**sec-default and an allowing `PreToolUse` hook**

The sec-default mod, which keeps an organization's permission rules away from the plugins a person installs in Claude Code, does not reach a person's classic `PreToolUse` hook that allows a call. In that case the engine raises no ask at all, the `tool.check` event never runs, and the host is not asked. Claude Code behaves the same way with no plugin loaded.